While wiring spreadsheet generation into a gym's membership dashboard, a developer drafts a Messages API request that names Anthropic's Excel capability and includes no tools, assuming that naming it is enough. One piece is missing from that draft.

The Excel capability is a pre-built Agent Skill, a package of instructions and resources that Claude reads and runs from a filesystem. Using any Skill through the Claude API, pre-built or custom, has a prerequisite: the code execution tool. Skills run inside that tool's container, the environment in which Claude reads the Skill's `SKILL.md` instruction file with bash and runs bundled scripts.

The request therefore needs two things together. It lists the Skill's `type` and `skill_id` (`xlsx` for Excel) in `container.skills`, and it includes the code execution tool.